**Q: It's late in the month and I can't tell where my paycheck went. What would Claude actually show me if I connected my accounts?**

With Personal Finance in Claude, you can ask "Where did my money go this month?" Claude adds up spending across the accounts you connected and sorts it by category. In Anthropic's illustrative example, with payday 10 days away, the total is $4,309.37, more than half of it rent and utilities and $1,024.51 food and drink.

Follow-ups go deeper: "Is that more than usual?", "Anything else I'm missing?" and "So what's left before payday?" In that example, Claude checks previous months, points to a membership renewal, identifies four payments that will leave checking before payday, and says $1,393.22 will remain. Claude can make mistakes, so confirm important figures with your bank.